A songwriter sits down with no theme, no mood and no idea what the song is for. She opens an AI tool and asks for lyrics, then asks again, unable to tell which version is closer to anything. Claude Academy's AI Fluency for Creative Work course identifies this as the immediate pitfall of using AI in creative practice: reaching for AI when you do not know what you want.

The course contrasts it with convergence and skill atrophy, which it calls the long-term pitfalls. Its Delegation and Diligence lesson also sets out an order of steps that starts in the right place for her. Problem Awareness comes first and means being clear on the problem you are actually solving before reaching for a tool. The songwriter would step back, work out what she wants from the song, and consider AI afterwards.